A reply such as "5" is far shorter than a workout plan or a draft email, and the two example evals in the Claude Cookbook's "Building evals" recipe (March 3, 2024) reflect the gap. Free-form answers to the open-ended questions, which a human grades, are requested with a limit of 2048. Integer-only answers about how many legs an animal has, which code grades, are requested with a limit of 5. The Anthropic Python SDK argument that carries both numbers is `max_tokens`.

```python
client.messages.create(model="claude-opus-4-8", max_tokens=2048, messages=messages)  # free-form
client.messages.create(model="claude-opus-4-8", max_tokens=5, messages=messages)     # integer only
```